Two conditions put a Zoom MCP product surface first in line for a request: the request is product-specific, and MCP coverage exists for that product. Otherwise the fallback is deterministic implementation through the REST or SDK skills. This ordering belongs to the "MCP Availability and Topology Notes" of `zoom-general`, a reference skill in the partner-built Zoom plugin in `anthropics/knowledge-work-plugins`, where MCP is the path for AI-agent tooling.